Token calculation at a new user turn after a tool use cycle differs on models that strip previous thinking blocks, such as Claude Haiku 4.5 on the Claude API. The earlier thinking tokens no longer count toward the context window. Everything else from before still does: tools, messages, tool use blocks and tool results. The thinking block in the current `assistant` turn counts as well.